The maker of a dog-walking scheduler left the automatic-credentials option off when setting up a route from Claude agents to her private bookings MCP server. She has copied the ID and domain, and her Docker Compose setup still lacks credentials.

In MCP tunnels on Claude Platform (research preview, access by request), a deployment without programmatic access needs two more items beyond the tunnel ID and tunnel domain.

The first is the **tunnel token**. It is revealed with the eye icon next to **Token** on the tunnel detail page in the Claude Console, and it must be treated as a secret.

The second is a **CA certificate** that she generates herself and registers on the tunnel. She then supplies the token and her server certificate to the tunnel stack as secrets. Connectivity begins once the stack dials in with the token and the CA certificate is registered.